# Worked example: from first run to graded result for an Agent Skill

The `csv-analyzer` skill has a test case whose prompt asks for the top 3 months by revenue in a sales CSV, drawn as a bar chart.

**Run first, assert second.** The author runs the test case with only a prompt, an expected output and an input file. Assertions, the verifiable statements about what the output should contain or achieve, wait until the first round of outputs exists, because it is often unclear what "good" looks like before the skill has run.

**Add the checks.** Having seen the chart, the author edits the test case in `evals/evals.json` and adds a string array beside `id`, `prompt`, `expected_output` and `files`:

```json
"assertions": [
  "The output includes a bar chart image file",
  "The chart shows exactly 3 months",
  "Both axes are labeled",
  "The chart title or caption mentions revenue"
]
```

**Grade each one.** Every assertion is compared with the real output and recorded as PASS or FAIL, with evidence that points at the output instead of offering an opinion. The verdicts go into `grading.json`, where each member of `assertion_results` has `text`, `passed` and `evidence`:

```json
{
  "assertion_results": [
    { "text": "The output includes a bar chart image file", "passed": true,
      "evidence": "Found chart.png (45KB) in outputs directory" },
    { "text": "The chart shows exactly 3 months", "passed": true,
      "evidence": "Chart displays bars for March, July, and November" },
    { "text": "Both axes are labeled", "passed": false,
      "evidence": "Y-axis is labeled 'Revenue ($)' but X-axis has no label" },
    { "text": "The chart title or caption mentions revenue", "passed": true,
      "evidence": "Chart title reads 'Top 3 Months by Revenue'" }
  ],
  "summary": { "passed": 3, "failed": 1, "total": 4, "pass_rate": 0.75 }
}
```

Three of four assertions passed, so the `summary` object reports a `pass_rate` of 0.75. The evidence on the failed entry identifies the defect: the X-axis has no label.